**Q: Filtering compliance chats by organization: all I have are UUIDs. Do I need to convert them to `org_...` IDs first?**

No conversion is needed. The `organization_ids[]` query parameter of the Claude API's `GET /v1/compliance/apps/chats` accepts either form, an `org_...` ID or an organization UUID. It is an optional array of strings, so you can filter by more than one organization. If you don't have the IDs, enumerate them with `GET /v1/compliance/organizations` and then pass them along:

```http
GET /v1/compliance/organizations
GET /v1/compliance/apps/chats?organization_ids[]=ORG_UUID
```

Each chat in the response carries an `organization_uuid` field identifying the organization it belongs to.